After rolling out an outbound proxy, the team behind a subtitle-translation tool notices that a test pod from an unrelated namespace can connect to the agent API. Their network policy, which used to block that, is unchanged.

The cause is a second policy. Enabling the egress gateway of self-hosted Claude Managed Agents on Kubernetes adds one over the servers' pods, and it admits every source on port 8400, the API's port. Network policies add up, so one admitting policy is enough to let a connection through.

To keep your own limit, set this in `cma-server-values.yaml` alongside the other gateway values:

```yaml
egressGateway:
  ownAPIPortPolicy: true
```

Your policies must then allow three sources on port 8400: your clients or load balancer, the sandboxes and dispatcher in the `cma` namespace, and pods labeled `anthropic.com/role: environment` in `cma-server`. Allow any Prometheus scraper on port 9464 there too.